**Terminology check: what separates "traditional tool use" from "programmatic tool calling" on the Claude API? Both seem to end up running my functions.**

They differ in what makes the calls. With traditional tool use, each tool call is its own round trip through the model. With programmatic tool calling, a supported model such as claude-opus-5-6 writes code, and that code calls your tools from inside a code execution container, which is a sandbox for running code. One script can make many calls without the model being sampled for each one. In workflows that use several tools, the result is fewer model round trips, lower latency and lower token use. The feature requires the code execution tool at version `code_execution_20260120` or later.